Crash safety in a Claude eval runner rests on two habits. Each result row goes to disk the moment its case completes instead of in one batch at the end, and resume is idempotent on the (case, rep) key, which identifies one repetition of one case. After a restart, finished cases remain, exactly the rows already written are skipped, and no duplicate-rep row appears whose score and transcript come from different calls.